**Q: MCP tool returns `structuredContent`. Where do I find it in the TypeScript Agent SDK?**

Look at `tool_use_result` on the `SDKUserMessage` that carries the tool's `tool_result` block. For such a tool it's an object with two members to know: `structuredContent`, which holds what the MCP server sent, and `content`, which holds the `McpOutput` value.

Your code shouldn't assume the structured member is always there. Results from subagents don't include `structuredContent`. Claude Code v2.1.287 or later also drops it when it serializes to more than 1,048,576 characters of JSON, setting `structuredContentOmitted: true` in its place; in-process SDK server tools are exempt from that cap, and tools declaring an MCP Apps `ui://` resource follow a different limit.